**We have a Claude Tag Bundle Domain that allows some requests. I assumed that once I delete it, all of those requests get blocked. Is that right?**

Not necessarily. Deleting a Bundle Domain with the Delete Bundle Domain method in the beta Claude API does not flip its effect. The requests that the Bundle Domain used to allow are decided afterwards by whatever else covers them. The same holds in the other direction: if the deleted Bundle Domain was blocking requests, those requests are not allowed simply because it is gone, and the decision passes to whatever else covers them. Before you send `DELETE /v1/organizations/claude_tag/bundles/{bundle_id}/domains/{domain_id}`, check what else applies to those requests, because that determines the outcome.